# Getting a recommendation on what to disable in Claude Code

When a Claude Code user wants advice on which add-ons to turn off, one checkup covers three kinds at once: user-installed skills, MCP servers, and plugins. It lists each of them and suggests disabling those that saw no use. The user gets this report by typing a command at the Claude Code prompt during a session, and that command is `/doctor`:

```text
/doctor
```